**`Claude Code exited after an unrecoverable interface error`**

```text
Claude Code exited after an unrecoverable interface error (<error>).
```

Claude Code prints this line as it exits when its terminal interface has hit an error that it can't recover from. The message can come from either of Claude Code's two renderers, classic or fullscreen, and the underlying error appears in the parentheses. Recovery means starting Claude Code again. To continue the conversation that was interrupted, run `claude --resume` in the same directory. Versions before v2.1.236 exited in this situation without printing the message.